**Q: Are the prompts in the claude-cookbooks classification evaluation the same ones the tutorial notebook uses? I want to be sure I'm testing what I just read.**

They are. The evaluation loads 3 prompts from `prompts.py`, and they are the same ones used in the tutorial notebook, `guide.ipynb`. The functions in `prompts.py` are identical to the notebook's functions with one difference: instead of calling the Claude API, they just return the prompt. Promptfoo, the evaluation tool that the cookbook uses, takes over from that point. It handles the orchestration of calling the API and storing the results, so the prompt functions in the evaluation do neither job themselves.